**Q: I'm reviewing a pull request that chains Zoom user creation with meeting creation. Beyond the happy path, what should I check for?**

Three best practices from the Zoom plugin's "User and Meeting Creation Chain" guide (anthropics/knowledge-work-plugins on GitHub) apply directly. First, the code should implement rollback logic that cleans up if later steps fail; the guide's own example deletes the newly created user when meeting creation fails. Second, it should validate input early, for example by checking the email format before making API calls. Third, it should log all operations, which the guide says aids debugging and audit. The same list also recommends the `autoCreate` action for automation, caching access tokens, and exponential backoff for rate limits.